Saved-copy formats in Claude for Manufacturing's shared reply rules depend on what the file is. Controlled documents (customer quote, supplier RFQ package, NCR, escape notification, 8D, trade study memo) are `.docx`. Tables someone works in (internal cost sheet, bid comparison, ranked candidates, scrap or downtime lists) are `.xlsx`. A report or dashboard is the HTML page, per `artifact-style.md`, and a record uses its contract's format. A document should be saved as a file wherever the person downloads from a file card, as in Cowork.